**Q: I'm starting from a pile of project data and no structure at all. What can Claude do on the database side if I hook it up to Softr?**

Starting with no schema is covered. Through the Softr connector, which gives Claude direct access to your workspace in the Softr app builder, Claude can create tables and the fields that match your project. It can then structure your records and import them. If you have already connected data sources to Softr, Claude can browse those too. So the database work falls into three parts: designing tables and fields, bringing records in, and looking through existing connected sources.